Two separate things come into existence when you set up Enterprise Frontier Safeguards (beta) customer-owned storage on Google Cloud through the Admin API. The real bucket comes from applying a Terraform file. Anthropic's record of it comes earlier, from registering the bucket, which leaves Google Cloud untouched and lets the Claude Console supply Terraform commands with your values. The API calls that record an External Storage, while the Claude Console says storage destination.